A physiotherapist joining a clinic finds an old message in the staff chat with a link for getting into the clinic's Claude organization. She clicks it and it doesn't work.

An invite link to a Claude Team or Enterprise organization stops working once the admin disables or regenerates it. The fix is to ask the admin for a new link.

A link is one of several routes in besides organization discovery, the feature that lets people find their organization when signing up with a work email:

- Invite link: shared by an admin, it lets a person join directly.
- Email invitation: sent by an admin or an existing member of the organization.
- Admin invitation: an admin adds the person directly from admin settings.